A research software engineer has two jobs this week: redesigning how a simulation library exposes its settings, and working through a long backlog of repetitive fixes. She currently treats both the same way, watching Claude Code and nudging it after every step, and she wonders whether all that attention is needed.

Claude Code work doesn't have to run one way. One option is hands-on steering, where she stays involved and guides the session. The other is an autonomous goal or loop run, where Claude Code works with less supervision. She can make that choice separately for each job. The Claude Academy course Claude Code in Action teaches how to choose between the two. It also sets a rule for the autonomous side: verify an unsupervised run in proportion to how little it was watched.